**Q: I want a dashboard of every script Claude ran in our Office files. Filtering on `auto_accept` returns almost nothing. What should I filter on?**

Filter the `agent.tool_execution` spans, which record Claude for M365 tool calls, on `tool_name` equal to `execute_office_js`. That tool runs the scripts Claude writes, so the filter returns all of them, including those that changed the document.

A filter or alert on `tool.accept_decision` `auto_accept` alone misses every script run in "Ask before edits" and "Accept all edits" mode, where `execute_office_js` is usually recorded as `deferred`. In "Skip all permissions" mode it is usually recorded as `auto_accept`.

These spans reach a custom OpenTelemetry collector, which Claude Enterprise organizations and direct-provider deployments (Amazon Bedrock, Vertex AI, Microsoft Foundry, or an LLM gateway) can configure.